An operations analyst opens the HTML file produced by the tres-recon-gaps skill, part of the TRES Finance plugin for Claude Code, and looks for a place to sign in so that his fixes will reach the ledger. There is no such place, and none is needed.

The dashboard makes no HTTP requests. It is a pure display interface, so clicking a button on it changes nothing in the data. All mutations, meaning the actual changes, are executed by Claude after the user copies a prompt from the dashboard and pastes it into the chat. Claude already has an authenticated MCP session, which is why no credentials are needed in the browser. The analyst's routine is to click an action button on a row, switch to the Claude chat and paste.